A bug needs fixing, a file needs changing, a question about code needs an answer, or a development workflow needs support. Each of these four jobs falls within the abilities of one Anthropic application, Claude Code. Because it is a terminal-based assistant, a programmer brings these requests to it in the command line. Its help covers making edits to files as well as responding to programming questions.